Recently blocked is the name that the review tab of Claude Code's `/permissions` command took in version 2.1.314 (October 30, 2026). Two behaviors changed along with the name. The tab's footer began saying what Esc will do with marked rows. The tab also started refusing to approve a call that the user can't read in full, which includes a call that the terminal is too short to show.